**Q: So CircleCI's Chunk just has Claude write a patch and leaves me to find out whether it passes CI?**

No, validation happens before the fix reaches you. Chunk, the autonomous agent CircleCI built with Claude, works as a closed loop: a natural language task goes in and a validated pull request comes out. Claude generates a fix, and CircleCI pipelines validate it. If the pipeline fails, Claude reattempts. What the customer receives is a pull request that is already "green." The CI pipeline serves as attestation that the change meets testing, linting and static analysis standards.